**Pre-migration checklist question: where should I hunt for "use a subagent" instructions before moving to Claude Fable 5.2?**

Look in three places: system prompts, skills, and agent files. Any of them can hold standing lines that tell the model to hand work off to subagents, so searching only the main system prompt can miss some.

Read through those files before the migration so you know what they ask for. You don't have to delete every such line up front. Run your tests on Claude Fable 5.2, and if the model delegates too much, take out the lines you no longer need. This check matters for spending, since subagents can make up a large part of what a session costs.